**With a Bedrock service role, do I assume the role myself?**

*I'm used to assuming IAM roles before making AWS calls. Our admin says we're using a service role for Claude in Amazon Bedrock. Same routine?*

Not quite: Bedrock assumes the service role on your behalf when you call the API. Your part is to pass the role, and that requires a permission. The AWS administrator who provisions the Bedrock service role grants developers `iam:PassRole` on the service role's ARN, so ask your admin for that if you don't have it yet.

This is the recommended authentication path for Claude in Amazon Bedrock, using AWS-managed keys for the most secure, long-lived access. The Amazon Bedrock documentation for `bedrock-mantle` explains how to associate the role with your requests.